For API tracing with Datadog, the Console sends the header `dd-llmobs-enabled: true`. Claude Code 2.1.314 (October 30, 2026) brought a skill's Datadog setup into agreement by having it send that header too. The release also removed an outdated `xattr` step for macOS from the same skill's directions for installing `ant`. Both edits were made to the `/claude-api` skill.